**Worked example: one round of a cost search, with predictions**

A team is running an eval-driven search to cut the cost of a Claude-powered app. Each configuration under test is called a cell, and each thing that can be changed, such as the prompt, the model or the effort setting, is a lever.

The first proposal for the round changes both the prompt and the effort. The team sends it back, because a round should move exactly one axis against a frozen arm, a comparison configuration held fixed. With two axes moving, neither a win nor a regression could be attributed. The revised proposal edits only the prompt.

Before anything runs, the optimizer that wrote the proposal must also commit to predictions. For every cell it gives a point estimate and an 80% interval for score, and the same pair for cost. It names falsifiers too, statements of the form "if X happens, the lever is dead; say so."

After the run, the team compares each outcome with its interval. If outcomes missed, the next round's intervals are shifted and widened. Run this way, each round corrects the optimizer's own predictions.

A measured search shows the effect. In round 2, both cells landed just below the intervals that the optimizer had solved for. The optimizer reported the miss and re-centered. The falsifier it then registered for round 3 is what cleanly caught that the prompt lever produced no win.